**Finding who created a project**

A project's creator is reported by Anthropic's Compliance API as a tagged ID plus an email address, in the subfields `id` and `email_address`. Client code has to allow for their absence, because null is returned once the creator's account is deleted or once the creator has stopped being a member of an organization that the calling key may read. On `GET /v1/compliance/apps/projects` (List projects), this information sits in each project's `user` field.